**The `me` keyword in user-level OAuth apps**

`me` is a keyword that stands in for `userId` or `accountId` in Zoom REST API paths, and its behavior varies with the app type. For a user-level OAuth app, it resolves to the authenticated user. The Zoom Plugin's API Architecture reference says such apps must use it, because supplying a `userId` causes an invalid token error.

```bash
GET /v2/users/me
GET /v2/users/me/meetings
```